A document control clerk expects to be called whenever two systems disagree about a drawing's version, and she wants to know what information will reach her. On a revision mismatch, the `supplier-quote-request` skill in the Claude for Manufacturing plugin tells Claude to name both revisions, both sources and both dates. It also tells Claude not to resolve the conflict, because this is a controlled-document question whose owner is not the skill.

In the skill's sample report, the document library holds 4471-B at Rev C, dated 2026-06-11, while the NetSuite item master records Rev B and the open demand on PO-8841 was placed against Rev B. The report notes that those cannot both be current and ends: "I need document control to confirm which revision this sourcing action is against before anything goes to a supplier."